Three symptoms can appear when a support bot sends Claude all of its static and dynamic context in the prompt and that context is large: costs run high, responses slow down, and the context window limit is reached. A technique exists that has been shown to lower API costs, shorten response times and raise accuracy in support systems with extensive context requirements. It is Retrieval Augmented Generation (RAG), which dynamically retrieves the information relevant to each query, and Anthropic's cookbook has a RAG recipe with a worked example.